**When do I reply to Claude's wait call?**

*Beginner question on async tools in the Claude Messages API: Claude's response contains nothing but a call to `wait`. Do I respond now or later?*

That depends on whether any call is running, meaning its latest `tool_result` has `status: "running"`.

If one is, hold the wait call: leave it unanswered until a running call finishes or the time limit passes. Then send one message that has both the answer to `wait` and the late results. No request is open during the hold, because your application does the waiting.

If nothing is running, there is nothing to wait for, so answer immediately. These rules cover a response whose only call is `wait`. When another tool is called with it, answer everything right away.